**Worked example: a single-select picker from the `build-mcp-app` skill**

This example follows the picker template of the `build-mcp-app` skill (plugin `mcp-server-dev`, repository anthropics/claude-plugins-official) from server to click. A picker is an MCP app widget that lists items and lets the user choose one.

On the server, the picker's HTML, with the ext-apps bundle already inlined and held in `pickerHtml`, is published at a `ui://` address. `registerAppResource` and `RESOURCE_MIME_TYPE` come from `@modelcontextprotocol/ext-apps/server`.

```typescript
registerAppResource(server, "Picker", "ui://widgets/picker.html", {},
  async () => ({
    contents: [{ uri: "ui://widgets/picker.html", mimeType: RESOURCE_MIME_TYPE, text: pickerHtml }],
  }),
);
```

The tool behind the picker returns one text item holding `JSON.stringify({ items: [{ id, label, sub? }] })`, where `sub` is optional.

Inside the widget's `<script type="module">`, the code follows the pattern that the skill's templates share: take `App` from `globalThis.ExtApps`, construct it with a name and version, assign `ontoolresult` to parse `content[0].text`, and then await `connect()`.

```javascript
const { App } = globalThis.ExtApps;
(async () => {
  const app = new App({ name: "Picker", version: "1.0.0" }, {});
  const ul = document.getElementById("list");

  app.ontoolresult = ({ content }) => {
    const { items } = JSON.parse(content[0].text);
    ul.innerHTML = "";
    for (const it of items) {
      const li = document.createElement("li");
      li.innerHTML = `<div>${it.label}</div><div class="sub">${it.sub ?? ""}</div>`;
      li.addEventListener("click", () => {
        app.sendMessage({
          role: "user",
          content: [{ type: "text", text: `Selected: ${it.id}` }],
        });
      });
      ul.append(li);
    }
  };

  await app.connect();
})();
```

Each item becomes a clickable list entry showing its `label` above its `sub` line. A click reports the choice to the conversation through `app.sendMessage` with `role: "user"`. The message carries the item's `id`, not its label, so an item whose `id` is `a1` produces the text `Selected: a1`.